The Summary table in the claude-api skill's full eval viewer has clickable variant rows. Clicking a non-baseline row opens a drawer holding that variant's diff and the rationale behind the change. That content comes from the variant's `change.md` / `change.patch` files, so each non-baseline variant needs them. When they are missing, the drawer still opens but has nothing in it. With more than one variant, click every non-baseline row to confirm.